A planning meeting at a veterinary-scheduling company ends with one open question: what has to be in place before clinic groups can pay Anthropic themselves for the Claude usage in the product?

The feature is Linked billing, part of Claude Platform OAuth, and it has three prerequisites. Two are on the company's side:

- An OAuth app, which is the product's registration with Anthropic.
- An identity provider that issues tokens to the product's back end.

The third is on the customer's side. Each clinic group needs a Claude organization that pays Anthropic directly, so the sales team should ask about that before offering the option.

The plan should also record that Claude Platform OAuth is in beta. It might not be suitable for production use, and its endpoints, parameters, and behavior can change.